After reading a draft protocol, a foundation's program officer sends it back with two questions: what makes this the right moment, and what will be different once the results are in? The investigator has addressed neither.

The clinical-trial-protocol skill, part of Anthropic's healthcare plugin, has Claude cover both in the last two paragraphs of the Study Rationale (Section 2.1). The paragraph titled "Why This Study Now" runs about 15 lines. It cites recent developments, such as a newly available intervention, a new understanding of the disease, or recent FDA guidance found in the skill's Step 1 research. It also gives preliminary evidence: preclinical data, pilot studies and similar trials.

The Study Impact paragraph, about 10 lines, explains what the study contributes to the field, how its results will inform clinical practice or regulatory decisions, and what future research they will enable.